**`acceptEdits`, `default`, `dontAsk` and `plan` at the permission mode step**

These four Claude Agent SDK permission modes act differently when Claude Code reaches the permission mode step for a tool call:

- `acceptEdits` approves a defined set of file operations.
- `default` passes the call on to the allow rules.
- `dontAsk` also passes the call on to the allow rules.
- `plan` sends some calls to the `canUseTool` callback, while others can go to auto mode's classifier instead.